Oluwaseun submits event photos to a newspaper's web form through an automated browser. He tried pointing at the attachment field by its pixel position and wants to know what the upload action actually expects.

In the browser toolset of the Claude platform's beta Messages API, the `file_upload` tool takes a `BetaBrowserFileUploadInput`, which sets the value of a file-input element to one or more files. Its `target` must be an element reference, a `BetaBrowserRefTarget` from a prior `read_page` or `find` result, so a coordinate will not do. At least one of `paths` or `document_ids` is required. The optional `tab_id` defaults to the active tab when omitted.

```json
{
  "target": {"type": "ref", "ref": "ref_7"},
  "paths": ["/photos/parade.jpg"]
}
```

Here the file-input element `ref_7` in the active tab receives one file.